**My eval is plain pass/fail. Must `grade` be a dictionary in the hill-climbing results file? The example I saw uses one.**

It doesn't have to be. In a `results.jsonl` row for the `/claude-api hillclimb` eval loop, `grade` accepts three forms: a bool, a number, or a dict mapping metric ids to numbers. A pass/fail eval can write `"grade": true`.

The dict form suits evals with several metrics. When one of them is judge-kind, you can record the judge's reasoning in `explanation`, an optional key that sits next to `grade` (not inside it) and maps a metric id to text:

```json
{ "prompt_id": "case_17", "rep": 0,
  "grade": {"pass": 1, "quality": 7.2},
  "explanation": {"quality": "Cites two sources; balanced."} }
```